**First cost review on the Claude API. What am I supposed to estimate before touching any code?**

Size a savings ceiling for each lever that applies. A ceiling is an upper bound computed only from the spend that the lever can affect. Four are typical:

- **Prompt caching:** spend on input that is shared and byte-stable across requests, repriced at your model's cache-read rate.
- **Batch processing:** 50% of standard-tier spend that nobody is waiting on.
- **Input hygiene:** the share of input spend on reference material, tool schemas or oversized media that could be removed or deferred.
- **Effort or model changes:** published tradeoff curves applied to your biggest spend concentrations, stated as a range.

Drop any lever that your platform doesn't support before sizing it, since availability on Anthropic's own API doesn't automatically carry over to Bedrock, Vertex or Foundry.